**Continuing down the fallback list after a failed Claude retry**

In two Claude SDKs, an error on a non-streaming retry leads to the next fallback entry. A Ruby caller whose final entry fails receives the refusal. A C# caller in that position has the final entry's error raised. Before moving on from a 400 error, C# resends once without the refusal's credit token, provided the retry carried a token and its entry set fields beyond `model`. The beta refusal fallback classes involved are Ruby's `Anthropic::BetaRefusalFallbackMiddleware` and C#'s `BetaRefusalFallbackHandler`.